Henrik, an engineering manager, set his data pipeline repository so that Claude would step in only on request. Then he noticed commits from it on one developer's pull requests, where nobody had commented or added a label.

This can be expected behavior for PR Steward, which pushes commits to address review feedback and attempts to fix failing checks and merge conflicts. In a repository whose **Steward** setting is **Manual (@claude steward)**, it normally starts when a person with write access comments `@claude steward` or adds the `claude-pr-steward-watching` label. There is one more route: if a developer selects **Act on its own**, PR Steward also starts on that developer's pull requests in a **Manual** repository.

Henrik can ask the developer whether she selected **Act on its own**. The same option suits any developer who wants PR Steward to start on their pull requests while the repository stays on **Manual**.